Who renews the token when an agent's MCP server uses OAuth? In Claude Managed Agents, Anthropic does so automatically, working from the stored refresh token. The mechanism applies to OAuth credentials kept in a vault. The developer's part is to create the credential with `client.beta.vaults.credentials.create` and to attach the vault to the session with `vault_ids`. The token does not go in the agent's `mcp_servers` array, which has no place for authentication.